**Q: We use prompt caching with async tools on the Claude Messages API. I figured the cache stays warm while Claude is waiting on a long job. Is that right?**

That assumption doesn't hold. When Claude calls the `wait` tool, your application holds the call by leaving it unanswered, and no request is open during that time. A wait that lasts longer than the prompt cache's lifetime loses the cache. Since your application does the holding, it also controls the duration. The time limit for one wait is the smaller of Claude's `timeout_seconds` and the tool's `max_wait_seconds`, and with neither set there's no limit, so compare your longest hold against the cache's lifetime.